Reconciling figures for a commodity-briefing app, an analyst finds two oddities. One trading client was stopped while its bill was still under the monthly limit. Another client's counted total finished above its limit after a burst of simultaneous requests.

Both follow from how a spend cap works in Linked billing (Claude Platform OAuth, beta), where the cap limits what one app can bill a customer each month. The cap counts token costs and web search fees at list prices, before any negotiated discount. The bill can therefore differ from the counted amount, and a discounted customer can reach the cap before their bill does.

The cap also isn't an exact stopping point. The request that crosses it is still served, and requests already running finish. The total can end above the cap, and the excess is larger when many requests run at once.